**Q: Python's `isinstance(x, dict)` in TypeScript: which approach won in run1-toml?**

A positive prototype check won. The difference report for run1-toml, in Anthropic's code-migration-kit-with-claude-code, compared two TypeScript ports of toml 0.10.2's encoder, and row 11 concerns the `isTable` definition.

Translation B, the scratch baseline, used a prototype check, given as `proto === Object.prototype || null`. Class instances therefore became leaf values and were stringified, as in Python, where `isinstance(x, dict)` is false for them. Translation A, the rulebook port, used an exclusion list: any object that is not an array, null, a tz class or a `CommentValue` counted as a table. As a result, A recursed into arbitrary class instances as tables.

The verdict was "native right", meaning that B's independent answer won as the faithful translation.